**Lukka Prediction Markets Data MCP: One Interface for Several Venues**

A prediction market is a venue where participants trade on the outcomes of events. Lukka Prediction Markets Data MCP is a connector, listed in the Claude marketplace, that brings intelligence about such markets to Claude. Its coverage spans five areas: market discovery, classification, pricing, open interest and volume. The data is drawn from several venues, among them Kalshi and Polymarket.

The company behind the connector is Lukka, a digital-asset data company whose clients are institutions. Its marketplace listing states that the connector exposes the same prediction market data that sits behind Lukka's commercial products. Access is read-only.

The central idea of the connector is normalization, meaning that data from different venues is presented behind a single interface. The practical result appears when one question is listed on two platforms: the two listings can be placed side by side and compared.

Classification follows the same cross-venue approach. Events are sorted under PMCS, the Prediction Market Classification System, which is a hierarchy of five levels. From the top down, they are:

1. category
2. supersector
3. macrosector
4. midsector
5. subsector

PMCS lets a user navigate by subject matter instead of relying on the tags that an individual venue applies to its own markets. Someone interested in a subject can start at the category level and move down toward a subsector.